# Decision Guide: Which Claude Tag Job Fits the Connections You Have?

Claude Tag is Claude working inside Slack channels, on Team and Enterprise plans. Several of its common jobs depend on a connection, meaning an external service that an admin has connected for the channel. Match the need to what is connected.

| The team needs | What Claude Tag does | Requirement |
|---|---|---|
| Eyes on production signals | Runs scheduled dashboard checks and investigates alerts as they arrive | A monitoring connection like Datadog, Sentry, or PagerDuty |
| Order in a request queue | Answers what it can in an intake channel, flags duplicates, and routes the rest | Slack content alone |
| Policy and runbook answers | Replies and includes the source | A docs connection like Google Drive, Notion, or Confluence |
| Numbers without writing queries | Turns a plain-language question into a warehouse query and a chart | A data warehouse connection |
| Bug fixes | Returns a reported bug as a draft pull request | GitHub |

When nothing is connected yet, request triage is the natural first choice, because it works from what is already in Slack.

Three more uses are common. For a project that stalls on sign-offs, Claude Tag posts standing status digests and runs follow-ups until an approval lands. For a discussion that has settled, it turns the thread into the decision doc, the customer reply, or the filed tickets. For individual work, a channel of your own serves for scratch questions, digests of channels you don't follow, and follow-ups on things you said you would do.